`YUVRawDataI420` is the interface through which the Zoom Video SDK for Windows exposes a raw video frame. The Windows API reference in the partner-built Zoom plugin (anthropics/knowledge-work-plugins) lists two ways to reach the pixel data. `GetYBuffer()`, `GetUBuffer()` and `GetVBuffer()` each return one plane separately, while `GetBuffer()` returns the full YUV buffer and `GetBufferLen()` returns its length. An alpha channel, which is optional, is reached through `GetAlphaBuffer()`.

```cpp
virtual char* GetYBuffer() = 0;
virtual char* GetUBuffer() = 0;
virtual char* GetVBuffer() = 0;
virtual char* GetAlphaBuffer() = 0;      // Optional alpha channel
virtual char* GetBuffer() = 0;           // Full YUV buffer
virtual unsigned int GetBufferLen() = 0;
```